Crossword constructors rely on a clue-checking agent that runs in a locked-down sandbox. The developer added a new online dictionary to the prompt, yet reading its pages fails and searches never surface it.

The agent's Claude Managed Agents environment uses `limited` networking, and in that mode the environment's `allowed_hosts` list also governs the two web tools. `web_fetch` returns an error result for a URL whose host `allowed_hosts` does not match, while `web_search` omits results from such hosts. If `allowed_hosts` lists no hosts at all, neither tool returns a page or a search result.

The fix is to add the dictionary's host to `allowed_hosts`. That host then becomes open to the sandbox too. If the tools have their own `allowed_domains` lists, the dictionary belongs there as well. `unrestricted` networking and self-hosted environments do not limit the web tools this way.